# Interview prompts with model answers: deploying SPIRE workloads that call the Claude API

These prompts test practical knowledge of Workload Identity Federation with SPIRE, where a workload authenticates to the Claude API using a JWT-SVID (a signed token carrying its SPIFFE ID) written to a file by the spiffe-helper utility.

**"Describe the pod layout you would use."**
A strong answer names two containers and one shared volume. spiffe-helper runs as a sidecar, with the SPIRE Agent socket mounted into it from the host. An `emptyDir` volume is mounted at `/var/run/secrets/anthropic.com` in both containers. The application container sets `ANTHROPIC_IDENTITY_TOKEN_FILE=/var/run/secrets/anthropic.com/token`.

**"Why does the volume's medium matter?"**
The SVID is a bearer token. Setting `medium: Memory` backs the `emptyDir` with memory, so the token is never written to the node's disk.

**"The team prefers declaring resources to running commands. How do you register the pod?"**
A registration entry maps runtime selectors to a SPIFFE ID. Where spire-controller-manager is running, the `ClusterSPIFFEID` custom resource declares such entries and replaces direct calls to `spire-server entry create`. A good candidate asks whether the controller is installed before proposing it.

**"The same service must also run on a virtual machine. What changes for the helper?"**
On VMs and bare-metal hosts, spiffe-helper becomes a system service running alongside the workload. The helper and the workload are both pointed at a shared directory.

**"And what changes for registration there?"**
Kubernetes selectors give way to host-level ones such as `unix:uid:1000`. A candidate who suggests `unix:path` should add its prerequisite, which is `discover_workload_path = true` in the agent's unix workload attestor configuration.